**Beta client or regular client for a plain-text system message in Python?**

*I keep reaching for `client.beta.messages.create` out of habit. Is it required for a text-only system message mid-conversation, and how do I print the answer?*

The regular method is enough. Plain-text mid-conversation system messages are stable in the Claude Messages API on supported models such as Claude Opus 5.6. Call `client.messages.create`, and finish `messages` with the system entry right after a user turn:

```python
client = anthropic.Anthropic()

response = client.messages.create(
    model="claude-opus-5-6",
    max_tokens=1024,
    messages=[
        {"role": "user", "content": "Write a function that merges two lists."},
        {"role": "system", "content": "All code must include explicit type annotations."},
    ],
)

for block in response.content:
    if block.type == "text":
        print(block.text)
```

The loop walks `response.content` and prints `block.text` only for blocks whose type is `"text"`.